Default effort is the level the effort parameter takes on the Claude API when a request does not set it. Among the latest models, Claude Fable 5.2 alone defaults to `high`. Claude Opus 5.6, Claude Sonnet 5.6 and Claude Haiku 5.5 each default to `medium`. Getting any level other than the default requires setting effort explicitly in the request.